**I'm new to Claude Code and occasionally get a survey about session quality. Can I see it less often, or turn it off, including in VS Code?**

Use the `feedbackSurveyRate` setting. It's the probability, a number between `0` and `1`, that the session quality survey appears when a session is eligible for it. This example sets the probability to 0.05:

```json
{
  "feedbackSurveyRate": 0.05
}
```

Setting it to `0` keeps the survey from appearing at all. Any Claude Code settings file accepts the key, whether user (`~/.claude/settings.json`), project (`.claude/settings.json`), local (`.claude/settings.local.json`), or managed. You don't need a separate setting for your editor, because the survey in the VS Code extension follows the same rate.